**Our old system prints lots of floating-point numbers, and the last digits may not match after a rewrite. How does the code-modernization plugin handle comparing that kind of output?**

Floating-point output can be compared within a tolerance, provided the tolerance is declared and justified. The code-modernization plugin for Claude Code included this in version 1.0.0 so that the comparison of old and new output fits real output. The comparison result also lists any masks and approvals, so someone reading it can see which ones were applied rather than having them hidden behind a match.